**Rejecting bad input from a tool that the SDK executes**

Suppose a calendar function written for Claude in Python receives more guests than its limit of 10 allows. It does not need to build an error result or set `is_error` itself. An ordinary exception is enough:

```python
raise ValueError("Too many attendees (max 10)")
```

This works when the function is run by the tool runner, the beta feature of the Anthropic Python SDK whose internal duties include error wrapping. The function qualifies for that treatment by being decorated with `@beta_tool` and listed in the runner's `tools` argument.